**Three lines that close both branches**

A three-line Fermat+Dirichlet argument can finish both cases of a split proof once f(p) = p is known. That identity follows from substituting the hypothesis "p | f(n)" into the equation governing the constrained function f, in a problem asking for f(n) ≤ cn. Originally the argument divided on a prime p dividing f(n): index arguments in (ℤ/p^e)* settled one branch but not the other. Anthropic's math-olympiad skill gives this as its concrete example of a case split that was a detour.